A medical affairs lead wonders why some competitors in a report get a full paragraph, others a single bullet, and others only a table row. The category sections of the competitive map from the asset-comps skill (Anthropic's anthropics/life-sciences repository) assign space by the skill's competitor levels.

Each Level 1 or 2 drug gets one paragraph: mechanism, key efficacy and safety, major limitations and, last, how it compares with the drug being assessed. The exceptions are minor standard-of-care drugs and the two groups sharing a row in the Main rivals table, which get one paragraph per group. A category with three or more Level 2 drugs that get a paragraph also has a table comparing them. Minor standard-of-care drugs and marketed Level 3 or 4 drugs get a one- or two-sentence bullet under "Other programs". Level 3 and 4 programs still in development go in the Pipeline table.